**Q: I'm tweaking the quarterly estimated tax document that the tax-season-organizer skill produces. Can I trim the assumptions down to the bracket rate so it's shorter?**

No. The tax-season-organizer skill, part of Anthropic's small-business plugin in the knowledge-work-plugins repository, treats two things in that document as non-negotiable. The tax year must appear in the header, and the Assumptions section must list every assumption: the bracket rate, the business structure, the exclusion of state taxes, the deductible half of self-employment tax, and the deductions that were not applied. The skill's stated reason is practical. The accountant adjusts the estimate from those levers, so leaving one out costs them a rebuild.